The `architect` agent is the stage 2 owner in Harness Loop by Thinh Le, a Claude marketplace plugin giving AI coding agents a five-stage process. Used before implementation, it settles the architecture, exact contracts, failure modes, and acceptance criteria written as checks. A further task in its description is resolving project facts that are still unknown.